A Keycloak user is created for each agent and each subagent of a self-hosted Claude Managed Agents deployment, replacing the `agent_id` check that Keycloak does not perform on workload authorization grants. The user has no group. On its **Role mapping** tab, the administrator assigns only the roles of that agent's scopes. Keycloak adds a `default-roles-` role itself, and that role can stay.